Sample code for a headless Zoom bot on Linux is at https://github.com/zoom/meetingsdk-headless-linux-sample, and sample code for raw recording is at https://github.com/zoom/meetingsdk-linux-raw-recording-sample. Official documentation for the Zoom Meeting SDK for Linux lives at developers.zoom.us/docs/meeting-sdk/linux/. All three addresses appear among the references in `meeting-sdk/linux`, a skill of the partner-built Zoom plugin in the anthropics/knowledge-work-plugins repository.